**Q: So my Claude Opus 5 request got told its effort level "is not supported when thinking is disabled on this model". I see two things I could change. Which one?**

Either one clears the error, so pick by which setting you want to keep. The Claude API message reads:

```text
output_config.effort '{level}' is not supported when thinking is disabled on this model. Use effort 'high' or below, or enable thinking.
```

If thinking should stay off, bring effort down from `xhigh` or `max` to `high`. If the effort level matters more, turn on adaptive thinking by omitting `thinking` or sending `{"type": "adaptive"}`. You need only one of the two edits. The same 400 and the same pair of fixes apply to Claude Sonnet 5.5 and Claude Haiku 5.5.